Omar manages catalog enrichment for an online shop and wants a progress bar for each Message Batch. He has been estimating progress from elapsed time, which tells him nothing about failures.

The Claude API's List Message Batches endpoint (`GET /v1/messages/batches`, beta API reference) supplies real numbers. In its example response, a batch has a `request_counts` object that counts requests as `processing`, `succeeded`, `errored`, `canceled` and `expired`, along with a `results_url`:

```json
"request_counts": {
  "canceled": 10,
  "errored": 30,
  "expired": 10,
  "processing": 100,
  "succeeded": 50
},
"results_url": "https://api.anthropic.com/v1/messages/batches/msgbatch_013Zva2CMHLNnXjNJJKqJ2EF/results"
```

Omar can draw one segment of the bar for each of the five counts. The `results_url` has the form `https://api.anthropic.com/v1/messages/batches/{batch id}/results`, so his dashboard can display it beside each bar.